**Why a redaction hook can still expose the original output**

Unredacted text can reach Claude in Claude Code's experimental Code Mode even when a `PostToolUse` hook on the `REPL` tool replaced it, if the returned copy has the wrong field types. Three fields must stay strings: `code`, `stdout`, and `stderr`. An empty stream is therefore written as `"stdout": ""`, not as `null`. The `error` field has two acceptable forms, a string or no field at all. These rules govern the copy of `tool_response` that the hook returns as `updatedToolOutput`.